A systems administrator at a publishing house tried to add the company's key on claude.ai and got "The encryption key couldn't be added." He has since found and fixed the mistake in his key management service. Expecting to retype everything, he starts collecting the key details in a scratch file.

The scratch file is unnecessary. When adding a customer-managed encryption key (CMEK) fails on claude.ai, the retry begins from what was entered before:

1. Click **Add key** again. The dialog box opens with the earlier details.
2. Select the checkbox.
3. Click **Continue**.
4. Click **Add**.

Clicking **Add** runs the check on the key, so fixing the cause of the first failure belongs before these four steps.